**Is reading the judge's explanations enough of an audit?**

*I skimmed the judge's reasoning on my Claude app's baseline eval and it sounded sensible throughout. Can I call the grading verified?*

Not yet, because the reasoning is only one of three things to compare. Pick a handful of the lowest-scoring baseline cases and, for each, read the model's actual output, the judge's reasoning and the expected value together. That comparison answers two separate questions. Did the judge grade this output fairly? And is the ground truth, the expected value itself, correct? Sensible-sounding reasoning can't settle the second question, as a judge can argue well from a wrong expected answer. Complete this spot-check before round 1 of a hill-climb, since a bad rubric or expected value would misdirect every round.